# Decision Guide: Too Many Zoom WebSocket Events

When an app receives more Zoom WebSocket events than it wants, the event reference in the Zoom plugin (a partner-built Claude plugin in Anthropic's knowledge-work-plugins repository) suggests three remedies. The choice depends on what is surplus.

**If whole event types are unneeded, subscribe selectively.** Event selection lives in the Zoom Marketplace app. Go to **Feature** → **Event Subscriptions**, select **WebSockets** as the method type, check only the events the app needs, and save. The reference notes that a subscription can be modified at any time and that the change takes effect immediately.

**If only some events of a type matter, filter in the handler.** The handler drops events that don't match its criteria. The plugin's example keeps meeting events from specific hosts:

```javascript
ws.on('message', (data) => {
  const event = JSON.parse(data);
  
  // Only process meetings from specific hosts
  const allowedHosts = ['host1@example.com', 'host2@example.com'];
  
  if (event.event.startsWith('meeting.') && 
      event.payload.object.host_id &&
      !allowedHosts.includes(getHostEmail(event.payload.object.host_id))) {
    return; // Skip this event
  }
  
  processEvent(event);
});
```

An event is skipped only when three conditions hold together: its name begins with `meeting.`, its object has a `host_id`, and the email that `getHostEmail` returns for that ID is missing from `allowedHosts`. Everything else goes on to `processEvent(event)`.

**If different events belong to different code, use multiple subscriptions.** This third option routes different events to different handlers.